**Is checking `stop_reason` enough to catch refusals and failed turns in Claude Managed Agents when async tools are on?**

Not by itself. In a session with async tools (Managed Agents beta; the agent makes tool calls from short scripts that it writes), look in three places:

- `stop_reason` on idle events, as your client does today
- `stop_details` on idle events
- `session.error` events

Field names depend on the SDK: Java and PHP use `stopReason` and `stopDetails`, while C# and Go use `StopReason` and `StopDetails`. Keep in mind that the agent can stop on a refusal or an error while its scripts stay open, and those scripts can keep the session `running`.